Before Presien created /loop, its agentic intelligence platform built with Claude, safety workflows were manual and reactive, according to Anthropic's case study. Managers sifted through dashboards and video clips to assess risk, reports were compiled by hand, and safety briefings were often generic. Teams had no way to gain insights across a project, cross-reference alerts against regulations, or catch compliance issues before they became incidents.